Drata's MCP (Model Context Protocol) server, as its Claude marketplace listing describes it, "allows automating all aspects of GRC" directly inside the Drata platform. GRC stands for governance, risk and compliance. The listing says the server covers the full lifecycle of eight kinds of things: controls, policies, risks, evidence, frameworks, vendors, personnel, and devices.